Two models are being trialed side by side in an airline crew rostering assistant. Its sidebar collects the notes Claude writes between tool calls by reading `text` blocks. With one model the sidebar fills up, while with `claude-fable-5-2` those notes are missing.

The notes are progress updates, a beta feature of Claude Platform, and their block type depends on the model. They arrive as `thinking` blocks on `claude-fable-5-2`, `claude-mythos-5-2`, `claude-fable-5-1`, `claude-mythos-5-1`, `claude-fable-5`, `claude-opus-5-6`, `claude-opus-5-5`, `claude-sonnet-5-6` and `claude-sonnet-5-5`. Other models put such notes in `text` blocks.

The sidebar should therefore read `thinking` blocks for the listed models. Those blocks are empty under the default thinking `display` value, `"omitted"`, so the request needs `display: "updates"` and the `thinking-display-updates-2026-08-18` beta. On Claude Opus 5.6, Claude Sonnet 5.6 and Claude Sonnet 5.5, shorter remarks remain `text`.